**`mcp-publisher login http`: the workflow**

`mcp-publisher login http` is the last of three steps in HTTP authentication to the official MCP Registry (in preview). First, working in the server project directory, generate a file named `mcp-registry-auth` from a public/private key pair. Second, host that file on your domain at `/.well-known/mcp-registry-auth`. Third, run the login command. The Registry fetches the file from its own infrastructure during login, so it must be able to reach the endpoint itself.